**Following one Lambda call from IAM role to Claude API access**

Workload Identity Federation (WIF) lets an AWS workload authenticate to the Claude API by exchanging a token that AWS has signed. This passage follows a Lambda function that runs as the IAM role `inference-worker`.

*The route.* The function calls the AWS STS `GetWebIdentityToken` API. The other route, a Kubernetes projected token, works only inside a pod, so Lambda, EC2 and ECS all use STS. An EKS pod can take either route: STS is recommended, and the projected token needs fewer configuration steps.

*The token.* STS uses the AWS credentials that the function already has and returns an OIDC token. The token carries an AWS signature and asserts the caller's IAM identity. Its `sub` claim holds the role ARN, which has the form `arn:aws:iam::<account>:role/<role-name>`.

*The rule.* A federation rule in the Anthropic organization maps matching tokens to a service account:

```json
{
  "name": "prod-inference",
  "issuer_id": "fdis_...",
  "match": {
    "subject_prefix": "arn:aws:iam::123456789012:role/inference-worker",
    "audience": "https://api.anthropic.com"
  },
  "target": { "type": "service_account", "service_account_id": "svac_..." },
  "workspace_id": "wrkspc_...",
  "oauth_scope": "workspace:developer",
  "token_lifetime_seconds": 600
}
```

Both fields under `match` apply to the function's token. `subject_prefix` is matched against the ARN in `sub`. `audience` is matched against the audience that the function passed to `GetWebIdentityToken`, so this function requests its token for `https://api.anthropic.com`.

*The result.* The rule `prod-inference` maps `inference-worker` to the service account named in `target`, with the `workspace:developer` scope and a token lifetime of 600 seconds.